An agent in Priya's invoicing tool meets the instruction "pick the appropriate template from `templates/`". Her client currently tries to list that folder on every MCP server it connects to, hoping the call works.

The MCP Skills Extension (SEP-2640, created 2026-04-23) forbids that guessing. The method that lists a directory's direct children, `resources/directory/read`, is optional. The extension defines a single setting for it: `directoryRead`, a boolean that defaults to `false` and signals that the server implements the method. Priya's client should look for this in the server's capabilities:

```json
{
  "capabilities": {
    "extensions": {
      "io.modelcontextprotocol/skills": {
        "directoryRead": true
      }
    }
  }
}
```

Clients MUST NOT call `resources/directory/read` against a server that has not declared `directoryRead: true`. A server that declares the extension with an empty object supports no optional features, so the call is off limits there too.